Readers of a fact-checking newsroom submit links to any site on the web, and an agent must open each one. A second agent only reads the newsroom's own style-guide site. The developer left network access unspecified for both and moved on.

Each Claude Managed Agents environment, the sandbox config a session runs in, should have its networking set explicitly instead of relying on the API default. The choice depends on whether the hosts can be listed in advance.

The link checker cannot know its hosts ahead of time, which is the one case that calls for `unrestricted`. The style-guide agent has a known destination, so `limited` is preferred, with that site in `allowed_hosts`. Of the networking choices, only `limited` restricts `web_fetch` and `web_search`, and it restricts them to the listed hosts.